**Walking a customer through changing what an app can bill**

To raise, lower or add a monthly amount, a customer with the Admin or Billing role clicks the app and picks **Edit spend cap** or **Set spend cap**. Taking the amount away goes through **Edit spend cap** as well, followed by **Remove cap**. The fallback for apps without their own cap appears under **Default spend cap**, with **Set default** or **Edit**. These Linked billing (beta) steps take place on Anthropic's side, not in the developer's product: the customer uses the Linked platforms page of the Claude Console.